**Build once for every place the dialog box shows**

Developers planning beta sign-up with Claude for a connector don't have to budget work per surface. Claude's request to their authorization server stays the same wherever the person made their choice. That holds whether the connector was added from a suggestion in a chat or from the Connectors Directory, both of which bring up the dialog box containing **Continue with Claude**.